**`inline_agents` during a migration from `coordinator`**

`subagents.inline_agents` controls whether a Claude Managed Agents (beta) agent on the `multiagent_20261001` type may delegate to agents it defines itself. It is on by default, so an agent migrated from the older `coordinator` type needs `{"type": "disabled"}` to stay with its listed agents. With dynamic workflows on, disable `workflows.inline_agents` too and repeat those agents in `workflows.predefined_agents`. These Python members of the `multiagent` block assume one listed agent, `reviewer`:

```python
"subagents": {"type": "enabled", "predefined_agents": [reviewer.id],
              "inline_agents": {"type": "disabled"}},
"workflows": {"type": "enabled", "predefined_agents": [reviewer.id],
              "inline_agents": {"type": "disabled"}},
```